**Fetching a first page of Plugins from the command line**

With an accepted key, such as an Admin API key with the `read:plugins` scope, stored in `ANTHROPIC_API_KEY`, a Claude Enterprise organization (without HIPAA readiness enabled) can fetch its Plugins from a shell using two headers. One carries the key after the word `Bearer`, and the other states the API version:

```bash
curl https://api.anthropic.com/v1/organizations/plugins \
    -H 'anthropic-version: 2026-10-21' \
    -H "Authorization: Bearer $ANTHROPIC_API_KEY"
```

That command calls the Claude API's List Plugins endpoint, `GET /v1/organizations/plugins`.